**Two slow jobs, one finished: getting the news to the user**

An agent has started a data export and an index rebuild with async tools, the Claude Messages API feature for sending a slow tool's result later. The export completes, Claude describes the outcome, and it then calls `wait` because the rebuild is unfinished. Since the description comes before a tool call, some Claude models may return it as something other than a `text` block, and the user may never see it. If the description has to be shown, the fix is a tool for messaging the user, such as `send_to_user`, whose sample definition isn't tied to a particular model.